**Why the HTTP status matters when reading a Zoom error code**

Invalid credentials and an exceeded rate limit are different problems, yet the Zoom plugin's table of Zoom REST API error codes gives both the same number: with HTTP 401 for the first and HTTP 429 for the second, the code is `200`. Bad JSON or a validation error (HTTP 400) and a meeting that cannot be found (HTTP 404) likewise share a number, code `300`. The table is in `common-errors.md`, within the partner-built Zoom plugin in Anthropic's knowledge-work-plugins repository.